A graduate student runs Claude Code on the lab's remote server, connected over SSH and inside tmux. Dragging the mouse across an answer doesn't select it, and scrolling misbehaves, so he has been retyping snippets into his notes.

Claude Code's terminal interface captures mouse events, and that can break copy, paste, and scrolling over SSH or in tmux. Holding Shift while selecting bypasses the capture. He can also configure tmux to pass mouse events through.

Two built-in commands avoid the mouse altogether:

```
/copy
/export
```

`/copy` places Claude's last response on the clipboard. `/export` writes the entire conversation to a file, which is the better fit when he wants a whole afternoon's analysis in his notes.